`organization_level_scoped_api_key_required` is a `403` error code from the Claude Tag API (beta, Claude Enterprise organizations only). Its message reads:

```text
this API takes a scoped API key that is bound at the organization level
```

It means that what the request sent isn't an Enterprise Admin API key belonging to the organization as a whole. The fix is to ask the organization's primary owner for such a key.